# The life of one labor rate in Claude for Manufacturing

This sequence follows a single rate through the states defined in `secret-config.md`, a shared rules file of the Claude for Manufacturing plugin. The figures are that file's own examples.

**Stage 1: a placeholder at onboarding.** The plant has no confirmed number yet, so during the `onboarding` skill it records its best guess together with the assumption behind it:

```markdown
- **Labor rate:** placeholder 62.00/hr - assumed from the FY25 budget, not confirmed
```

This counts as a valid rate because the plant supplied it and has seen it. A "typical" shop rate reached for by the model, or a figure looked up somewhere, would be nobody's number and would be refused.

**Stage 2: pricing under a label.** Skills price on the placeholder, mark each affected line and the cost sheet "placeholder rate — not confirmed", and leave the item by name on the gaps list, the list of things still missing.

**Stage 3: the real value arrives.** Someone says "update our labour rate". That re-runs `onboarding` step 10 for this one rate, setting the current state beside the proposed value. The value is shown back once in the approval draft so a typo can be spotted.

**Stage 4: confirmation.** After an explicit yes, only that line of the rates file is rewritten, with the giver's name and the date, and the rates page is saved again:

```markdown
- **Labor rate:** confirmed 71.00/hr - given by Pat Doyle, 2026-10-02
```

The item drops off the gaps list. The same happens if the real value arrives as an environment variable, in which case the state is *set in environment*.

**Stage 5: clearing.** Saying "clear our rates" returns the named rates to **not set**, again only after a yes.